Three situations in a Claude Code self-hosted environment (public beta on Team and Enterprise plans) can lead to the same spawn reason. The `spawn-runner` hook, which starts on-demand runners, exited 1. The hook outlasted `--hook-timeout`. Or the orchestrator gave the request back to Anthropic and never ran the hook, as happens during a stop. The first two are examples of the orchestrator reporting a failure that can be retried. For any of them, an orchestrator on Claude Code v2.1.318 or later sets `CLAUDE_RUNNER_SPAWN_REASON` on the following request to `hook_failed`.